**Verifying the Agent Proxy's certificate from the runners' side**

`Verification: OK` is the output that shows the listener certificate of a self-hosted Agent Proxy for Claude Code (public beta) is valid as seen from the network of your self-hosted runners. The check uses one CA file only, the proxy's serving CA certificate, `serving-ca.crt`. On a machine in the runners' network that has a copy of it, test port 8443 with `openssl s_client`:

```bash
timeout 10 openssl s_client -connect <proxy-host>:8443 -CAfile serving-ca.crt -verify_hostname <proxy-host> -verify_return_error -brief </dev/null
```

`-verify_hostname` is for a host name, and an IP address takes `-verify_ip` instead.